**Q: I made an admin API key in one org's admin portal. I figured it would cover all the organizations in our Claude for Government tenant. Why doesn't it?**

A key created in the organization admin portal reads only the organization where it was created, so it can't see the other organizations in your tenant. Cross-organization access needs a different kind of key, and which one depends on the data you want:

- To read audit events for every organization in the tenant, use a tenant-wide key for the Compliance API.
- To read usage and estimated cost across organizations in the tenant, use a tenant usage key.

The organization-level admin API key remains the right choice when a tool needs a single organization's data.